Annotating a variable or parameter as an HTTP transport on `anthropic` Python SDK 1.x calls for a class from `httpx2`, the fork of `httpx` that serves as the SDK's HTTP layer. Synchronous code uses `httpx2.BaseTransport` and asynchronous code uses `httpx2.AsyncBaseTransport`. The SDK itself no longer supplies names for this purpose, because the re-exports `anthropic.Transport` and `anthropic._types.AsyncTransport` are gone in 1.x.